Ravi, a data engineer, lives in tmux. He runs Claude Code in one pane and set up a hook, a command that Claude Code runs automatically on an event, to send a desktop alert through the `terminalSequence` JSON field. Nothing ever pops up.

Inside tmux 3.3 or later, the OSC sequences that carry these alerts reach the terminal application only when the tmux option `allow-passthrough` is turned on. Its value decides which panes may send:

- `on` covers only the panes tmux is showing.
- `all` adds the other panes of a session he is attached to, and needs tmux 3.4 or later.

Because Ravi often switches away from the Claude Code pane, `all` suits him if his tmux is 3.4 or newer. He should know that the option isn't specific to Claude Code: every program running in those panes gets the same passthrough.